The values `2026-10-21` and `experimental-claude-tag-2026-10-21` appear in the sample curl request that deletes a Claude Tag Bundle credential. The first goes in the `anthropic-version` header, typed as a string, and the second goes in the `anthropic-beta` header, typed as an array of AnthropicBeta. Both headers are marked optional for this call, which is the Claude API's beta Delete Bundle Credential endpoint.